**Q: I'm writing a switch statement over session state for Claude Managed Agents on Amazon Bedrock. Which values do I need to cover? I was expecting something like "completed" or "failed".**

Those two are not among them. The `status` field of a Managed Agents session object on Amazon Bedrock (beta) gives the session's current status, and it takes one of four string values: `"rescheduling"`, `"running"`, `"idle"` or `"terminated"`. A switch with those four branches covers the listed set. In Anthropic's example response to `POST /anthropic/v1/sessions`, the newly created session comes back with this value:

```json
"status": "idle"
```